Request logs on Anthropic's server at `pivot.claude.ai` can end up holding sign-in material from a Claude for M365 deployment in two ways. An organization may have written a credential into the query string of its manifest URL, which then arrives and is logged on every load of the Office add-in. Or a user may sign in with Vertex AI, which sends Google's one-time authorization code back to that server in a query string that logs can capture. These are the two exceptions to the general rule for Claude for M365 sign-in credentials, which otherwise travel to the services the sign-in is for.